**Worked example: a three-lead call list**

Suppose an owner using Anthropic's Small Business plugin wants a short list and runs the `call-list` skill with `--n` set to 3. That argument sets how many leads to surface; it accepts 1–10 and defaults to 5. The owner leaves out `--date`, so the list is built for today. Another day could be given in `YYYY-MM-DD` format.

**Selection.** The ranking comes from the plugin's `lead-triage` skill. Because at least three leads exist, the skill has Claude take exactly three, however large the pipeline is. If two leads tie for third place, the one with an unanswered inbound signal is preferred. Had `lead-triage` reported flat scores, Claude would present its CRM-fact ladder order instead and say so.

**Cards.** Each of the three leads gets a call card in this shape:

```
{Rank}. {Contact Name} — {Company}
Deal: {currency code} {amount} | Stage: {stage} | Last contact: {X days ago}
Signal: {most recent activity}

TALKING POINTS
• {point from email/deal context}
• {point from email/deal context}
• {open question to ask}

GOAL FOR THIS CALL: {one sentence — advance to next stage / re-engage / close}
```

**Calendar.** Claude then offers a 20-minute block for each lead on the target date, showing three proposed entries:

```
{time slot} — Call: {Contact Name} ({Company})
```

No event exists yet at this point. The skill waits for the owner to confirm which calls to block. If the owner approves only two of the three, those two are the events that get created.